A vinyl record shop's recommendation bot was prototyped on the Claude API and is about to move to the cloud account the shop already pays for. Before reusing its logic for returned reasoning and cached prompts, the developer asks whether that behavior is experimental or limited to one host.

Thinking context and caching, meaning which earlier thinking blocks a model keeps, how they count against the context window and what invalidates the prompt cache, has stable status. It is stable on the Claude API, Amazon Bedrock, Amazon Bedrock (bedrock-runtime), Claude Platform on AWS, Claude Models on Google Cloud in both the Anthropic managed and Google managed forms, and Microsoft Foundry. It is also eligible for ZDR (zero data retention), with restrictions that apply to Covered Models. The model version still decides which blocks are kept by default.